**A viewer that lags a whole turn behind**

Support leads at Sofia's company watch agent sessions on a web page fed by a database. During long turns the page sat frozen, then filled in all at once at the end. Her backend uses the Claude Agent SDK for Python with a `SessionStore`, the adapter to which the SDK mirrors session transcripts.

Version 0.1.73 added the `session_store_flush` option to `ClaudeAgentOptions`, with the values `"batched"` and `"eager"`. With `"eager"`, the transcript mirror delivers frames to `SessionStore.append()` in near-real-time instead of waiting for the end-of-turn flush.

```python
options = ClaudeAgentOptions(session_store_flush="eager")
```

Sofia added this setting to the options that already configure her store, and the page began updating during turns. Besides live-tailing UIs like hers, the eager mode enables cross-process resume and crash-durability use cases.